**For a tutoring app in Go I'd like Claude's working in a collapsible area and the answer below it. How does each part come back?**

As separate blocks in the response's `Content`. When thinking is active, the Anthropic Go SDK gives you one or more `anthropic.ThinkingBlock` items first and the final `anthropic.TextBlock` after them. Switch on `block.AsAny()`; the reasoning is in `Thinking` and the answer in `Text`:

```go
for _, block := range resp.Content {
    switch b := block.AsAny().(type) {
    case anthropic.ThinkingBlock:
        fmt.Println("[thinking]", b.Thinking)
    case anthropic.TextBlock:
        fmt.Println(b.Text)
    }
}
```

On Fable 5/5.1/5.2, Mythos 5/5.1/5.2, Opus 4.7+ and Sonnet 5+, the collapsible area stays empty unless the request sets `Display: anthropic.ThinkingConfigAdaptiveDisplaySummarized` in `ThinkingConfigAdaptiveParam`.